**Q: Before we pick a language for a new Claude agent: which SDKs can stream responses while the SDK runs the tool loop automatically?**

Six of them can. The feature you're describing is the tool runner, a beta helper that runs your tools and handles the request/response cycle with Claude. Its streaming mode is available in the Python, TypeScript, C#, Go, Java and Ruby SDKs.

There are two exceptions to plan around. PHP has a tool runner, but streaming is not currently available with it. Rust has no tool runner at all, so Rust code uses the manual tool-use loop.

The switch differs by language: `stream=True` in Python, `stream: true` in TypeScript, `runner.Streaming()` in C#, `NewToolRunnerStreaming` with `AllStreaming(ctx)` in Go, `runner.streaming()` in Java and `each_streaming` in Ruby.